A full sync in Argo CD runs the setup component of the Claude Enterprise MCP tunnel stack every time, with two exceptions. Setup doesn't run when the chart value `setup.skip` is `true`, and it doesn't run when you use your own server certificate. The component saves the certificates in a Secret that has the same name as the Argo CD Application, so an Application called `mcp-tunnel` has its certificates in a Secret called `mcp-tunnel`.